A legal-research startup keeps a config file of Claude models its engineers may call, and someone proposes a column marking which ones can produce output at the higher speed.

Fast mode, which offers up to 2.5x higher output tokens per second at premium pricing, is supported by five model IDs:

- `claude-fable-5-2`
- `claude-mythos-5-2`
- `claude-opus-5-6`
- `claude-opus-5-5`
- `claude-opus-5`

A plain yes/no column would mislead, because status depends on the model. Fast mode is available for Claude Fable 5.2, Claude Mythos 5.2 and Claude Opus 5.5. Claude Opus 5.6 has it on Claude Models on Google Cloud (Anthropic managed) and Claude Models on Google Cloud (Google managed). For Claude Opus 5 it is in research preview. Some models also require the `fast-mode-2026-02-01` beta header in Messages API requests, which is worth a column of its own.